**Pricing model of seat-based Claude Enterprise plans**

A seat-based Claude Enterprise plan, the legacy plan with Standard and Premium seats, charges a flat monthly fee for each seat, and that fee includes a usage allowance. Usage-based Enterprise billing follows a different model: its seat fee includes no usage, and consumption is charged separately at API rates. Standard and Premium seats are no longer available for new Enterprise contracts.